**Investigation log: the spend page and my cURL report disagree**

*Context.* I administer a Claude Enterprise organization. Until now I downloaded a CSV file from the spend by project or tag page in claude.ai (claude.ai/admin-settings/usage/projects), which gives totals with no code but only for the periods that it offers. I began calling the Usage and Cost Analytics API with cURL, grouped by project and by our `cost_code` project tag, a label that we put on projects. For one code, my total came out lower than the page's.

*Check 1: are we eligible?* Yes. Reports by project and project tag are a beta capability (header `analytics-usage-cost-2026-08-24`) for Claude Enterprise only. In a Claude Console organization, the API's cost breakdown would be by workspace.

*Check 2: did I fetch everything?* No. The response's `has_more` wasn't `false`, and cURL doesn't follow pages. I copied `next_page` into the `page` parameter, sent the same request again, and repeated until `has_more` was `false`. The SDK or the `ant` CLI would have requested each page for me. The gap shrank.

*Check 3: do both sources count the same tags?* They don't. A report by project tag considers only a project's own tags. Usage outside a project gets no tag value there, even if someone tagged the chat or session. The spend page's totals include tags on chats and sessions, and several colleagues had tagged chats outside any project. Including chat and session tags in an API report is a separate option, which I need if the two totals should cover the same tags.

*Side request.* My manager asked whether this report could cap individual spending. Setting a spend limit on each member is what the Spend Limits API is for.